`docker compose down` stops the stack early in a Docker Compose restore of self-hosted Claude Managed Agents, and it must run in the Compose directory where the stack was last started. Following a failed redeploy, that directory is the old one. Next, move to the old Compose directory and remain there for every later step. Bring up the database alone with this command:

```bash
docker compose up -d --wait postgres
```